**Two approvers by default, one for low-risk changes**

To ask for two approvers but accept one when a change is rated low risk, a Claude Approvals policy (public beta, Team and Enterprise plans) pairs a strict verdict with a conditional one. The file starts with `version: 1` and a `rules` list. The rule sets `paths: ["**"]` and two seats, and the rating comes from the custom classifier `repo/change_risk`. The exception is an `override` entry in `.claude/approvals.yml`:

```yaml
version: 1
rules:
  - purpose: "Two people. One is enough when the risk is low."
    paths: ["**"]
    verdict: { claude: comments, seats: 2 }
    override:
      - { if: "repo/change_risk = low", verdict: { claude: comments, seats: 1 } }
```